**Q: Filing a firewall ticket for a Claude Enterprise MCP tunnel. Which traffic do I ask for, and does our IP allowlist matter?**

Ask for two things: DNS, and outbound connections on TCP 443 to the required hostnames for MCP tunnels. Both are prerequisites for the Docker Compose deployment.

The IP allowlist is a separate item, and it applies only if your organization has one. In that case the deployment's egress address, or the egress address of its forward proxy, has to be added. An Owner makes that addition, so send the address to an Owner in addition to filing the firewall ticket with your network team.